**Q: New to the Claude API here. Which setting controls how much Claude Opus 5.6 thinks, and what should I set it to at first?**

The setting is called effort, and it is the main control over how much thinking Claude Opus 5.6 does. You set it with `output_config.effort`. Start with `medium`, which is also the default.

The spelling depends on your SDK language:

| Where | Name |
| --- | --- |
| Claude API request | `output_config.effort` |
| Java and PHP SDKs | `outputConfig.effort` |
| C# and Go SDKs | `OutputConfig.Effort` |

Treat `medium` as a starting point. From there, try several levels on your own tasks, `low` among them, and compare quality, tokens, and cost per task.